**Entry name and manifest name in Claude Code plugins**

The entry name and the manifest name are the two names of a Claude Code marketplace plugin. The entry name is the `name` in `marketplace.json`. It forms the install id `<entry-name>@<marketplace>`, which users type to install, which `claude plugin list` shows, and which Claude Code writes as the key under `enabledPlugins` in the user's settings file. The manifest name is the `name` in the plugin's own `plugin.json`. It prefixes the plugin's skills and is what `claude plugin details` takes.